**`tools/list` on the Zoom MCP server**

`tools/list` is a Model Context Protocol (MCP) call, and the zoom-mcp skill in the Zoom plugin for Claude treats its response as the current source of truth about the Zoom MCP server's tools. The response is the place to look for four things:

- tool names
- descriptions
- parameter schemas
- newly added or removed tools

The skill also gives a direct warning: "Do not hardcode tool counts in client logic."